**Claude API feature eligibility tables**

The Claude API feature eligibility tables show which features qualify for three arrangements: legacy zero data retention (Legacy ZDR), Enterprise Frontier Safeguards ZDR (EFS ZDR, in beta) and HIPAA readiness. Each eligibility column uses "Yes", "Yes (qualified)" or "No". A "Yes" marks a feature as fully eligible. Under Legacy ZDR, it applies to a Covered Model, such as Claude Opus 5.6, only if the organization qualifies to use that model under Legacy ZDR.